Prompt caching lowers both the cost and the processing time of Claude API calls. It does so by resuming from a prompt prefix, the leading portion of a prompt, that is already cached, so that portion is not processed again. Four kinds of workload benefit especially: long multi-turn conversations, repetitive tasks that keep the same instructions, prompts containing many examples, and prompts that carry a large amount of context or background information.